Customers of an invoice-review service sometimes get two identical "your agent needs input" emails for one pause. The logs show two incoming requests with matching contents.

Repeat delivery is expected with Claude Managed Agents webhooks (beta): an endpoint can receive the same event more than once. The way to spot a repeat is the top-level `event.id`, a value such as `whe_9d5c1f7e...`. It is unique per event, not per delivery, so every attempt carries the same one. The `webhook-id` header holds the identical value.

The service should record each `event.id` it has handled and check incoming requests against that record. A match means a retry, which can be discarded, with a `2xx` response to acknowledge it. The nested `data.id` is a different field that identifies the resource, such as the session, so it is the wrong key for this check.